Following a teammate's screenshots, a developer on a library-catalog assistant expects a provider choice when linking a Google Cloud bucket. Whether one should appear depends on how the team reaches Claude.

To connect customer-owned storage for Enterprise Frontier Safeguards (EFS, beta), open the Claude Console's Data retention page (platform.claude.com/data-controls/retention), choose **Organization**, and click **Connect storage**. Be in the Anthropic organization whose workspaces will use the bucket.

- **Claude Platform:** select **Google Cloud Storage**.
- **Claude Models on Google Cloud (Anthropic managed):** no provider is requested, and the project number arrives prefilled. Any other behavior signals the wrong organization; open the Console from the project whose organization will use the bucket.

Contact your Anthropic account team when **Connect storage** is absent or unavailable, or when **Google Cloud Storage** reads **Not available yet**.